Four kinds of secret stay hidden from wildcard readers on Claude Platform on AWS: credential secrets in vaults, webhook signing secrets, encryption key material, and the header values of telemetry destinations. The surrounding records are visible, though. These include each vault, webhook, agent, and environment, all user profiles in the account, registered key ARNs with their metadata, the telemetry destinations, organization usage and cost data, and, when the Compliance API is on, the organization's Activity Feed. This visibility comes from `Get*` and `List*` in the managed IAM policies `AnthropicReadOnlyAccess`, `AnthropicInferenceAccess`, and `AnthropicLimitedAccess`.